**Q: Why can Ask Claude in Claude for Government tell me I have "2 hosts" saved in a setting but not which ones?**

That is a deliberate limit on every question in Ask Claude, the administrators' panel in the Claude for Government admin portal. For a list or free text that you type into a setting, Claude is given only how much is saved, such as "2 hosts". It isn't given the saved content, so it can't name the hosts.

A related limit covers secrets: Claude isn't given tokens, keys, or any values that the admin portal masks.